Tomasz runs a genealogy site that turns old parish records into readable family histories with Claude. He has written a small Python function that prints each outgoing call, and he cannot tell where to plug it in.

A function that runs around each request is middleware, and the Anthropic Python SDK takes it at client creation. The constructor has a `middleware` parameter, and the value is a list even when it holds one function:

```python
from typing import Any

from anthropic import Anthropic, APIRequest, APIResponse, CallNext


def logging_middleware(request: APIRequest, call_next: CallNext) -> APIResponse[Any]:
    print(f"-> {request.method} {request.url}")
    return call_next(request)


client = Anthropic(middleware=[logging_middleware])
```

When Tomasz later writes a second function, both go into that same list as the client is created: `Anthropic(middleware=[first, second])`. They run in the order of registration, so `first` wraps `second`.